Half of a provisioning script for a laundry-pickup scheduling bot is already written. It creates cloud resources well enough, but the developer is stuck on where one input, a file needed for the storage setup, is supposed to come from. He had hoped never to open a browser.

On Claude Platform, customer-owned storage for Enterprise Frontier Safeguards (EFS, in beta) can be set up with the Admin API, but one step stays outside it. The Admin API covers three actions on the bucket in his own cloud account: registering it, activating it, and attaching it. The setup file isn't among them. It still comes from the Claude Console.

His runbook therefore has one Console step, getting the setup file, alongside the scripted register, activate, and attach steps.